**Q: First time using Claude for due diligence on a company. What should my prompt actually say?**

Cover three things: the decision that the analysis feeds, the documents Claude will work from, and the deliverables you expect back. A prompt about a biotech might include these lines:

```
I'm evaluating Meridian Therapeutics (~$4B mid-cap biotech) ahead of their Phase III readout. I've uploaded the 10-K, 10-Q, proxy, trial protocol, and patent filings.

Evaluate the science and trial design. Build a risk-adjusted pipeline valuation.

Produce a research memo and a downloadable model.
```

Here the Phase III readout anchors the decision, the five documents are named, and the memo and model are the deliverables. The same structure carries over to any company you evaluate, even though the documents change.